# How the nextflow-development skill matches a study to a pipeline and a genome

When the nextflow-development skill in Anthropic's bio-research plugin prepares a public GEO/SRA dataset, it makes two suggestions from the study's metadata. The library strategy, meaning the kind of sequencing experiment, determines the nf-core pipeline. The organism determines the reference genome.

Pipeline support comes in two levels. Three pipelines are fully supported, with configs, samplesheet generation and documentation: RNA-Seq data goes to nf-core/rnaseq, ATAC-seq data to nf-core/atacseq, and WGS/WXS data to nf-core/sarek. Four other strategies receive only a suggestion, and the user must set the pipeline up manually by following the nf-core documentation. ChIP-seq points to nf-core/chipseq, Bisulfite-Seq to nf-core/methylseq, miRNA-Seq to nf-core/smrnaseq, and Amplicon data to nf-core/ampliseq.

Genome suggestions cover common organisms:

| Organism | Suggested genome |
|---|---|
| Homo sapiens | GRCh38 |
| Mus musculus | GRCm39 |
| Rattus norvegicus | Rnor_6.0 |
| Saccharomyces cerevisiae (yeast S288C) | R64-1-1 |
| Drosophila melanogaster | BDGP6 |
| Caenorhabditis elegans | WBcel235 |
| Danio rerio | GRCz11 |
| Arabidopsis thaliana | TAIR10 |

These eight are not the whole mapping. The full list is kept in `scripts/config/genomes.yaml`.

The two lookups combine. A mouse ATAC-seq study would be matched to nf-core/atacseq with GRCm39 and would have full support. A zebrafish miRNA-Seq study would get GRCz11 and a suggestion of nf-core/smrnaseq, but the pipeline setup would be manual.